# Design note: auditing on-demand compaction with `prefix_diff.py`

**Context.** A long-running agent on the Claude API uses on-demand compaction (beta `compact-2026-09-04`). A compaction request returns a signed `compaction` block, and the *adopting* request sends that block in place of the summarized messages, followed by the kept turns. We want evidence that thinking in the kept turns stays verifiable. `prefix_diff.py` is a script that compares captured requests.

**Decision 1: send the block as a separate `assistant` message.** The script examines kept turns only in that form. It lines up the earlier and later requests using a kept thinking block present in both.

**Decision 2: capture the compaction request too.** With it available, the script runs three more checks:

- the compaction request's `system` and `tools` against the conversation's;
- the adopting request's `system` and `tools` against the compaction request's;
- the dropped range against the messages that the compaction request carried.

**Why configuration is compared.** The API accepts the block under any later `system` or `tools`, on any model that supports the beta, so acceptance of the block says nothing about the thinking. A change to either field can invalidate kept thinking, which is its only effect. Verification requires both fields to stay as the compaction request had them, apart from a `defer_loading: true` tool that nothing has referenced.

**Decision 3: constrain model routing.** Kept thinking also needs a model that can read it, and every compaction request since it was produced must have run on a model with preserved thinking. The router enforces both rules.